A startup hang lasting several minutes affected Claude Code on Bedrock when an `awsCredentialExport` helper ran on a network with restricted egress. The release that fixed it also raised `/code-review` findings quality on claude-opus-4-8 at every effort level, added `/add-dir`-style directory path suggestions to `/cd`, and extended `/login` to Anthropic-operated public gateway endpoints. All four changes belong to Claude Code 2.1.206.